Create a version, in the Claude Platform Plugins API, is checked by comparing versions. Record the plugin's `latest_version_id` before you upload. If the request then fails with a `5xx` or its response is lost, list the plugin's versions and look at those newer than the one you recorded. With no recorded ID, look at the versions created since your first attempt. The check consists of reads, so the API key needs a read scope as well as `write:plugins`.